**Why is my unpublished Linked billing app receiving `access_denied`?**

*A teammate tried to link to our new app and got refused. She's already a test user on our other app. I also can't edit the **Who can link** setting.*

Both symptoms are expected for a Linked billing app (Claude Platform OAuth, beta) that isn't live. Until it goes live, **Who can link** shows **Test users only** and is locked. Each app also keeps a separate **Test users** list, so your teammate's place on the other app's list doesn't count here. Anyone missing from this app's list is refused by the approval page, and if that person returns to your app, the app receives `access_denied`. Add her to this app's list in the Claude Console.